Jonas hosts a recipe-catalog service whose Model Context Protocol (MCP) endpoint lives at `https://example.com/public/mcp`. He wants to publish the document that tells clients where to sign in, and he is unsure which address it belongs at, since his endpoint is not at the top of the domain.

That document is the server's OAuth 2.0 Protected Resource Metadata (RFC 9728). When an MCP server serves it at a well-known URI, the MCP specification 2026-07-28 allows two locations:

- At the path of the MCP endpoint: `https://example.com/.well-known/oauth-protected-resource/public/mcp`
- At the root: `https://example.com/.well-known/oauth-protected-resource`

In the first form, the `/.well-known/oauth-protected-resource` segment comes right after the host, and the endpoint's path `/public/mcp` follows it. Either location is valid for Jonas. A client without a `resource_metadata` URL from a `WWW-Authenticate` header tries the path form first and the root form second.